In a long conversation with Claude, context window space goes to more than user messages and visible answers. Reasoning that Claude did ahead of its answers takes up room too, and reasoning retained from previous turns is counted as input. How much is retained has no single rule, since each Claude model determines which earlier pieces it keeps. Those pieces are the thinking blocks produced by the thinking feature.